General, news and finance are the three topics for which a web query in Claude Code can be specialized using one marketplace plugin. The same plugin lets results be filtered by domain or by time range, and it provides several search depths, with ultra-fast at one end and advanced at the other. These are key features of Tavily, a plugin that gives Claude Code real-time web search.